**Q: My computer use agent declares `computer_20251124` and started returning 400s once I moved to Claude Fable 5.2. What replaced it?**

The `computer_toolset_20260801` toolset did. On Claude Fable 5.2, a `tools` entry of type `computer_20251124` returns a 400 error on every platform except Amazon Bedrock. Declare `computer_toolset_20260801` instead, drop the beta header, and send the entry with no `name` and no display dimensions. Your agent loop also needs updating for the toolset.

Amazon Bedrock works differently: there, Claude Fable 5.2 and Claude Mythos 5.2 accept the earlier `computer_20251124` tool. With the InvokeModel API, put `computer-use-2025-11-24` in the `anthropic_beta` array of the request body.